"The final chart is here, but where is the cleaned dataset?" A public transit agency's developer is collecting ridership analyses from claude.ai chats, and a tool call in one message shows a script writing a scratch CSV on the way to the chart.

That chat continued in a session in the cloud. The Compliance API's Get chat messages, available to Claude Enterprise organizations, returns such a chat as one chat, with Claude's work shown as `tool_use` and `tool_result` blocks, but it doesn't return everything that occurs in the session. Files that Claude doesn't give the user, such as a script's intermediate files, stay in the session. They are in neither `files` nor `generated_files`, and no endpoint downloads them.

The collector should gather what the arrays list and stop searching for the scratch CSV.